# Design note: one Claude Code setup using all five customization options

**Background.** A team's first draft put every customization into skills, which are instructions that Claude Code loads on demand. Skills are only one of five options, alongside CLAUDE.md, subagents, hooks, and MCP servers. Each addresses a different problem, and a poor choice among them can produce unnecessary complexity or the wrong build altogether.

**Decision.** The team will combine the features instead of forcing everything into skills. Claude Code allows several of them to be used at the same time, and the plan follows a typical arrangement.

| Need | Feature |
|---|---|
| Always-on project standards | CLAUDE.md, the file loaded into every conversation |
| Task-specific expertise that loads on demand | Skills |
| Automated operations triggered by events | Hooks |
| Isolated execution contexts for delegated work | Subagents |
| External tools and integrations | MCP servers |

**Why integrations leave the skills draft.** The draft tried to cover connections to outside systems with skills. External tools and integrations come from MCP servers, and that is an entirely different category from what skills do.

**Why delegated work leaves the skills draft.** One drafted skill described a job that needs different tool access than the main conversation. That requirement is one of three reasons to prefer a subagent over a skill. The other two are wanting to delegate a task to a separate execution context and wanting isolation between the delegated work and the main context.

**What stays.** The items left as skills are the ones holding knowledge that Claude should apply automatically when the topic is relevant.